The Life Sciences AI Adoption Index is a self-assessment included in Anthropic's Enterprise AI Transformation Guide for Life Sciences. An organization completes it before running its first AI pilots in order to find its starting point. Every dimension in the Index receives a score that falls into one of three levels: Building foundation covers scores of 1–2, Growing capability covers 3–4, and Transformation ready covers 5–6.